Replacing a Claude Enterprise organization's IP allowlist through the Admin API takes one scope on the Enterprise Admin API key, and that same scope also lets the key read the list: `write:ip_allowlist`. When a key should be able to view the allowlist without the power to replace it, the narrower choice is `read:ip_allowlist`. The endpoints behind both scopes are in beta.